A script that outputs a banner or log message together with the key will fail as a credential command on Claude Code v2.1.227 or later. Its output should consist of the credential alone, written to stdout. Apart from that rule, any shell command qualifies, because Claude Code hands it to your system shell. Windows users can therefore supply an executable or a PowerShell invocation. This command, which fetches the credential for an organization's LLM gateway proxy, is configured under the `apiKeyHelper` settings key.